**Q: I assumed the Zoom plugin's Linux `CommandHandler` grabs the command channel in its constructor and treats any send as done. Is that how it works?**

Neither part holds. In this example from the partner-built Zoom plugin (Anthropic's knowledge-work-plugins repository), the constructor sets `m_cmdChannel` to `nullptr`. The `IZoomVideoSDKCmdChannel*` is fetched lazily from `IZoomVideoSDK::getCmdChannel()` on the first send and then checked for null. If no channel is available, the method returns `false`.

```cpp
if (!m_cmdChannel) {
    m_cmdChannel = m_sdk->getCmdChannel();
}

if (!m_cmdChannel) {
    printf("[CMD] Command channel not available\n");
    return false;
}

ZoomVideoSDKErrors err = m_cmdChannel->sendCommand(nullptr, command.c_str());
if (err == ZoomVideoSDKErrors_Success) {
    printf("[CMD] Sent to all: %s\n", command.c_str());
    return true;
}
```

A send counts as successful only when `sendCommand()` returns `ZoomVideoSDKErrors_Success`. Any other result from the Zoom Video SDK prints the error code and returns `false`.